A ski-resort booking assistant keeps one shared allow-list, labeled "AWS", of Claude models that get discounted retries after a refusal. Some of its services use Amazon Bedrock and others use Amazon Bedrock (bedrock-runtime), and the single list is wrong for both.

Fallback credit, the Messages API beta that lowers the cost of retrying a refused request on another model, has a different model set on each platform, with no overlap:

| Platform | Models |
| --- | --- |
| Amazon Bedrock (bedrock-runtime) | Claude Fable 5.2, Claude Opus 5.6, Claude Sonnet 5.6 |
| Amazon Bedrock | Claude Fable 5.1, Claude Mythos 5.1, Claude Fable 5, Claude Opus 5.5, Claude Opus 5, Claude Sonnet 5.5 |

The developer should split the list by platform. Claude Mythos 5.2 appears on neither. Both platforms accept the `fallback-credit-2026-07-01` beta header, and both bind the token to your caller identity, since they have no workspaces.